During a screen-shared call, Ikram wants to help a teammate find out why a Claude Code plugin seems half set up. One of the plugin's options is a token, and neither of them wants it to appear on the shared screen.

Running `claude plugin configure` without flags suits this, on Claude Code v2.1.285 or later:

```bash
claude plugin configure formatter@my-marketplace
```

Each option appears with up to three labels, in order: `required` or `optional`, then `sensitive` when the plugin's manifest declares the option sensitive, then `set` or `not set`. No saved values are printed, so the pair can look for an option that is `required` and `not set`.

Adding `--json` changes what is visible. The output then includes the saved values of options that aren't sensitive. The text of a sensitive option is never included.